`MIGRATION.md` for the Anthropic Python SDK goes beyond listing the breaking changes between 0.x and 1.x. It also states the new minimum Python version and gives the upgrade command. The first detail tells a team whether its interpreter is recent enough for the 1.x package, and the second tells it what to run to perform the upgrade. Both can be read at `https://github.com/anthropics/anthropic-sdk-python/blob/main/MIGRATION.md`, next to the before/after code for each breaking change.